**Fable 5 vs. Fable 5.1: any difference in where async tools work?**

None. Claude Fable 5 and Claude Fable 5.1 have matching availability for async tools, the Messages API feature in which your application reports a slow tool call as running and sends its result later. Both models are listed on the Claude API, Claude Models on Google Cloud (Anthropic managed and Google managed), Microsoft Foundry (hosted on Anthropic), Amazon Bedrock, Amazon Bedrock (bedrock-runtime), and Claude Platform on AWS.

The single gap is Microsoft Foundry (hosted on Azure), which lists neither model. On Amazon Bedrock (bedrock-runtime), calls must go through InvokeModel rather than Converse, and the feature isn't available in AWS GovCloud.